# How to send a Delete project request to the Compliance API with curl

These steps delete one Claude project using Anthropic's Compliance API from a shell. The call is a hard delete, and it works only on a project that has no attached chats.

**1. Get the project ID.** The path parameter `project_id` is a string. Use the ID exactly as the list endpoint returns it; `claude_proj_abc123` shows the format. Store it in a shell variable:

```bash
PROJECT_ID=claude_proj_abc123
```

**2. Have your key ready.** The command below reads the compliance API key from `$ANTHROPIC_COMPLIANCE_API_KEY` and sends it as a Bearer token in the `Authorization` header.

**3. Set the headers.** Delete project defines two string headers. `x-api-key` is optional, and the command below leaves it out. `anthropic-version` carries no optional marking, so include it; here its value is `2026-10-21`.

**4. Send the request.**

```bash
curl https://api.anthropic.com/v1/compliance/apps/projects/$PROJECT_ID \
    -X DELETE \
    -H 'anthropic-version: 2026-10-21' \
    -H "Authorization: Bearer $ANTHROPIC_COMPLIANCE_API_KEY"
```

**5. Read the result.** When the deletion succeeds, the status is HTTP 200 and the body is JSON with this shape, where the first two values are placeholders for the deleted project's ID:

```json
{
  "id": "id",
  "claude_project_id": "claude_project_id",
  "type": "claude_project_deleted"
}
```